Ten minutes, one minute and 4 hours are the figures to know after a workspace that had no bucket begins using your Amazon S3 bucket with Enterprise Frontier Safeguards (beta). The change usually takes effect inside 10 minutes but may need more. Four hours without new objects under `slab/` or `safeguards-data/slab/` is the point at which to contact your Anthropic account team. One minute is how long to wait before retrying, on Claude Platform, a Messages API request to that workspace that returned a 503 error with the code `storage_not_ready`.